A developer tuning an agent on Claude Opus 4.7 at its April 16, 2026 launch needed a beta header for one new control and none for the other. Giving the model an advisory token allowance for a whole agentic loop called for `task-budgets-2026-03-13` in the request; that beta feature is task budgets. Choosing the effort level above `high` and below `max` called for no header; that level is `xhigh`.